A clinical researcher named Tobias has never used an AI tool. His free time arrives in ten-minute gaps between appointments, and he assumes any training would be built for programmers and demand long sittings.

The Claude Academy course AI Fluency for Scientists (beta) suits his situation. It is meant for working scientists in the life sciences, whether their work is bench, computational or clinical, and it requires no AI experience. Each lesson takes 2 to 7 minutes, which fits inside one of his gaps.

Most lessons are hands-on exercises in Claude, so Tobias should expect to try things himself. Lesson 7, for example, takes 5 minutes and has learners open claude.ai in two browser tabs, send prompts and compare the answers.